**We manage Claude Desktop on 3P through the Enterprise Admin Console, so our policies are enforced on every device, correct?**

Not by the console alone, which doesn't keep a device on your settings. To enforce them in Claude Desktop on 3P (the third-party provider deployment), also deploy `forceLoginOrgUUID` in a machine-level managed profile.

Be careful with its value. The key limits which organizations users can sign in to in Claude Desktop. List your Enterprise Admin Console organization, plus every other organization people still need during the overlap period, when Claude Enterprise and the new deployment both run. Once it's deployed, use a test device to see which settings remain changeable.